Owen's MCP travel server pauses in the middle of a booking tool to ask the user which seat they want. He stored a pointer to the paused call in connection memory so the answer could find its way back, and he wonders whether state handles replace that.

SEP-2567, the Model Context Protocol proposal created on 2026-03-11, describes his setup but leaves it to another proposal. When a tool call triggered an `elicitation/create` or `sampling/createMessage` round-trip, the server had to match the eventual response to the in-flight tool call, and that correlation state lived implicitly in the session. SEP-2322, Multi Round-Trip Requests, resolves it by carrying the correlation state explicitly through the request/response cycle. Owen should look to SEP-2322 and the current MCP specification for his seat prompt.